**Q: Our app is free and users never type prompts to Claude; it just runs behind the scenes. For Enterprise Frontier Safeguards, that counts as internal use, doesn't it?**

It counts as **Customer use**. Before you accept the terms for Enterprise Frontier Safeguards (EFS, in beta), the Verification Portal can ask how your company uses your organization and those linked to it, and whether each processes protected health information (PHI).

**Internal use** means that only your team uses Claude, for example for coding help. **Customer use** means that people outside your business use your product or service. That definition still applies when the product is free or when end users cannot prompt the model, which describes your app.